**Before signing with a cloud provider**

The founders of a marathon-coaching app haven't picked where to run Claude. Their one firm requirement: months-long coaching threads must get condensed without freezing the chat.

That capability is background compaction, where a summary request runs alongside the live conversation and its result is swapped in later. It is in beta through the Messages API (beta `compact-2026-09-04`) on the Claude API, Amazon Bedrock, Amazon Bedrock (bedrock-runtime), Claude Platform on AWS, Claude Models on Google Cloud (Google managed), and Microsoft Foundry, whether hosted on Anthropic or on Azure.

Platform alone doesn't settle it, since each supports its own set of models. Claude Opus 5.6, for instance, is listed on the Claude API but not on Amazon Bedrock or Azure-hosted Foundry. Claude Opus 5.5, Opus 5, Opus 4.8, Sonnet 5.5, Sonnet 5 and Haiku 5.5 appear on every list, which leaves the founders free to move.